Some IAM actions on Claude Platform on AWS cannot be narrowed to one workspace. A workspace ARN has the form `arn:aws:aws-external-anthropic:{region}:{account-id}:workspace/{workspace-id}`, and naming one accomplishes nothing when the operation is account-scoped. Making a new workspace and enumerating existing ones both fall in that category. The corresponding actions, `aws-external-anthropic:CreateWorkspace` and `aws-external-anthropic:ListWorkspaces`, need a statement whose resource element is `"Resource": "*"`.